A team that wants Claude to work alongside it in Slack channels, and later to reach tools like its issue tracker or data warehouse, is looking for Claude Tag. The order matters when planning a rollout on a Team or Enterprise plan. First comes setup, which links the Slack workspace to Claude and switches the product on. Giving Claude access to those other tools comes afterward, as a follow-up task once the admin has launched.